**Before I write a client for the Connectors API, what are the prerequisites I could trip over?**

Check eligibility first, then headers. The Connectors API, which is part of the Admin API, is in beta for Claude Enterprise organizations. An organization with HIPAA readiness enabled can't use it.

Every request needs the beta header. Without it, the connector endpoints respond with 404 Not Found, which is easy to misread as a mistyped path.

```bash
curl --fail-with-body -sS \
  "https://api.anthropic.com/v1/organizations/connector_requests" \
  -H "x-api-key: $ANTHROPIC_COMPLIANCE_ACCESS_KEY" \
  -H "anthropic-version: 2026-10-21" \
  -H "anthropic-beta: ce-connectors-2026-09-16"
```

The Compliance Access Key in this call works for reads when it holds `read:compliance_org_data` and the Compliance API is on.